Working with Claude Managed Agents without an SDK means writing the request headers by hand. A cURL call states that its body is JSON, presents the API key, gives the API version `2026-10-21`, and names the beta `managed-agents-2026-04-01`. Those four values travel in `Content-Type`, `x-api-key`, `anthropic-version` and `anthropic-beta`, in that order. This request, which starts a session from an existing agent and environment, shows them inline:

```bash
curl -X POST https://api.anthropic.com/v1/sessions \
  -H "Content-Type: application/json" \
  -H "x-api-key: $ANTHROPIC_API_KEY" \
  -H "anthropic-version: 2026-10-21" \
  -H "anthropic-beta: managed-agents-2026-04-01" \
  -d '{"agent": "agent_abc123", "environment_id": "env_abc123"}'
```